**Before I add yet another secret to our pile: should creating a Claude API key just be the automatic first ticket on this project?**

Make the first ticket a decision about authentication, because you might not need a key. A Developer API key is a secret, created in the Claude Console, that lets your code call Claude through the Claude API. It is one way to authenticate, and Claude Platform also has methods that don't use a key. Review those and choose the one that fits the project.

If a Developer API key turns out to be the right fit, create it at `platform.claude.com/keys/api-keys`, store it somewhere safe such as a secrets manager, and set it in the `ANTHROPIC_API_KEY` environment variable.